`api.requestedAccessTokenVersion` on a Microsoft Entra app registration determines which token version Entra issues for that audience. In a Workload Identity Federation setup, the relevant registration is the one that represents the Claude API audience. Configured with `api.requestedAccessTokenVersion: 2`, it yields v2.0 tokens. An existing registration that you reuse with `requestedAccessTokenVersion` left unset yields v1.0 tokens instead. To confirm which one you are getting, decode a sample token and read its `ver` claim.